**Capabilities of the browser use tool at launch**

The browser use tool (`browser_toolset_20260801`), which launched on the Claude API on August 19, 2026, built on screenshot-and-click control by reading the page itself. It read four things: the accessibility tree, elements, forms, and tabs. It also added element references, form input, tab management, and download reporting. File upload was included as well, but it was opt-in.